# Review: two draft posts about Claude Code

A champion, the engineer who shares Claude Code techniques with a team, asked for feedback on two drafts for the team channel. The comments apply the guidance in Anthropic's Claude Code champion kit.

## Draft 1

The first draft is a multi-paragraph account of a refactor. Its last paragraph mentions that the author received a notification when Claude finished.

**Comment:** Cut this down. Long write-ups tend to be saved for later and then forgotten, while short posts with a screenshot tend to be copied and tried. The reusable part is the Stop hook, which Claude Code can be configured to use for a desktop notification when a long task completes. Lead with that and attach a screenshot.

**Revision:** *I configured a Stop hook so I receive a desktop notification when a long task completes. I started a refactor, stepped away, and was notified when it finished.*

## Draft 2

The second draft reads, "People keep asking how I trust Claude Code with shared code. I just do."

**Comment:** The length is fine, but nobody can act on it. The recommended answer to the trust question is plan mode. Pressing Shift+Tab cycles into it, Claude proposes exactly what it intends to change, and nothing is modified until the user approves. Give the keystroke.

**Revision:** *Plan mode is the reason I am comfortable using this on code that matters. Press Shift+Tab until you see "plan"; it lays out exactly which files it intends to touch before changing anything.*

Both revisions are short enough for someone scrolling past to absorb. A screenshot with one line of context or a brief before-and-after description would serve equally well.